**Our HTTP client automatically retries every 503. Is that safe for creating plugins with the Claude Enterprise Plugins API?**

Not when the error code is `registration_pending`. A 503 with that code from Create Plugin (`POST /v1/organizations/plugins`) means the Plugin and its version were stored but are not yet usable in claude.ai. Since the name is now held, a retried create would fail with `plugin_name_taken`.

Exempt this case from your retry logic. Read `plugin_id` and `plugin_version_id` from the error's `details`, which identify what was stored, then create a version on that stored Plugin, which completes it. This API is open to Claude Enterprise organizations only; Claude Platform (Claude Console) organizations and organizations with HIPAA readiness enabled don't have access.